**Changing and sending mail in a handler**

Archiving, starring, marking and labeling a message from an action handler in the Claude Agent SDK email-agent demo each need the email's ID. The calls are `archiveEmail`, `starEmail`, `unstarEmail`, `markAsRead`, `markAsUnread`, `addLabel(emailId, label)` and `removeLabel(emailId, label)`. Sending a message needs `to`, `subject` and `body`, with `cc`, `bcc` and `replyTo` optional, and yields a `messageId` from `sendEmail`. These TypeScript methods sit directly on the handler's `ActionContext`.

```typescript
await context.addLabel(params.emailId, "urgent");
await context.archiveEmail(params.emailId);
const { messageId } = await context.sendEmail({
  to: params.recipient,
  subject: "Payment reminder",
  body: "Invoice #2024-001 is overdue."
});
```